**Do session events use `role => user` like the Messages API?**

*I know `$client->messages->create` well. For beta sessions in the Anthropic PHP SDK, can I pass the same `['role' => 'user', 'content' => '...']` array?*

The shape differs. `$client->beta->sessions->events->send()` takes the session ID as its first argument, followed by an `events` array. A user message event is identified by `'type' => 'user.message'`, and its `content` is a list of blocks:

```php
$client->beta->sessions->events->send(
    $session->id,
    events: [
        [
            'type' => 'user.message',
            'content' => [['type' => 'text', 'text' => 'Summarize the open issues']],
        ],
    ],
);
```

Two `type` keys appear here. The outer one, `user.message`, describes the event, and the inner one, `text`, describes the content block. The method is reached through the client's `beta` namespace, and `$session->id` comes from your session object.